An administrator of a third-party (3P) Claude Desktop deployment can decide which Quick Entry shortcut people start with, or can leave them with none by using the value `off`. That choice reaches only the users who have not picked their own shortcut in Settings. The key that does this is `quickEntryDefaultShortcut`, which arrived with Claude Desktop v3.1623.0 (2026-10-20).